**Pre-launch checklist: a nightly bulk pipeline on the first-party Claude API**

The pipeline in this checklist uploads files, counts tokens, submits Messages requests in bulk and later lists its batches. Each stage touches a different endpoint with its own rules.

**Uploads stay within 500 MB.** The Files API (`POST /v1/files`), which stores files for use across multiple calls, has the largest request limit on the first-party API.

**Batch submissions stay within 256 MB.** That is the cap for the Message Batches API (`POST /v1/messages/batches`), which processes Messages requests asynchronously. A night's work of 600 MB needs at least three submissions.

**Token counts and one-off retries stay within 128 MB.** `POST /v1/messages/count_tokens` and `POST /v1/messages` share this figure.

**Any future agent stage stays within 32 MB.** The beta Sessions, Agents and Environments endpoints of Claude Managed Agents have the smallest limit.

**The error handler recognizes 413.** A request above its endpoint's limit fails with `request_too_large`. The fix is a smaller request.

**The batch lister uses the right cursor names.** Code written for `page` and `next_page` does not fit the Message Batches API. That API accepts `after_id` and `before_id` as query parameters and answers with `has_more`, `first_id` and `last_id`. The Models API and several Admin API endpoints work the same way. Verify the exact fields on each endpoint's reference page.

**The target is confirmed.** All four size figures belong to the first-party API at `https://api.anthropic.com`. On a cloud platform, consult that platform's documentation for its limits.